`get_preferences`, `save_memory` and `recall_memories` are the preference and memory tools of storefront-mcp-server, the MCP server that a hosted shopping agent calls in the `anthropics/commerce-agents` repository. `get_preferences` is a read that returns the profile plus injected memory facts. `save_memory` is a write, and what it writes is validated and filtered. `recall_memories` is a read.